**Choosing a time window to verify end-customer attribution**

Four hours is the typical window within which Claude usage data appears, and the wait can reach 24 hours, so the latest requests may be missing when you check attribution. A short, recent range such as one day suits the check, since longer ranges risk a timeout and mix in requests that predate your rollout of user profile IDs (the `uprof_` values naming end customers). These limits apply to the usage report in the Usage and Cost Analytics API (beta), used on the Claude API or Claude Models on Google Cloud (Anthropic managed).